**`<path> could not be resolved on disk` in Claude Code**

`<path> could not be resolved on disk` is a variant of the `Workspace not trusted` error that Claude Code can show when you start or restart a background session. Despite that grouping, it names a different cause: Claude Code couldn't find the session's directory on disk. Recreate the directory, or start a new session from a directory that exists.